One consultation across 300 tasks was all Claude Opus 5.5 made at `low` effort when a second model was available to advise it on the Chartography chart-reading benchmark. Scores were also lower in that setup: 59, 63 and 63, against 70, 68 and 68 when Opus 5.5 worked by itself. The nearly unused helper was Claude Fable 5.1, configured as the Claude Managed Agents advisor.